# Annotated script: provisioning a `wag` credential from a shell

A platform team that runs self-hosted Claude Managed Agents scripts one part of giving an agent access through a workload authorization grant (beta). With a grant, the server obtains an OAuth access token for each agent instead of using a token that the team supplies.

The agent's developer performs four steps for each agent that calls the MCP server: declare the server on the agent, have the authorization server allow the agent, create a vault with a `wag` credential, and check the response. This `ant` CLI command adds the credential in the third step.

```bash
ant beta:vaults:credentials create \
  --vault-id vlt_011CZkZDLs7fYzm3hXhGLUvx \
  --display-name Tickets \
  --beta managed-agents-2026-04-01,self-hosted-2026-12-01 \
  --auth '{type: wag, mcp_server_url: "https://mcp.example.com/tickets", scope: "tickets:read"}'
```

**`--beta`.** The flag replaces the default beta, so the value names both. Of the requests that give an agent access, only this one needs `self-hosted-2026-12-01`.

**`--auth`.** The credential's `auth` object travels in the flag, not through standard input. Some `ant` releases lose `scope` from standard input and report no error.

**After the command.** The script compares the response with what it sent. If the scope or tenant is absent or `null`, it deletes the credential and creates it again with the command above.

**What the script leaves out.** It doesn't call the validation endpoint for OAuth credentials. That endpoint can't test a `wag` credential and returns a `400` error, so the team verifies the grant by running test sessions.